Someone writing a museum guide app has given Claude a tool for looking up exhibits and cannot tell why some visitor questions trigger a lookup while others get a direct reply. Nothing in the request says when the tool should run.

The Claude API controls this with the `tool_choice` parameter, which has four values:

- `{"type": "auto"}`: Claude decides whether to use tools. This is the default.
- `{"type": "any"}`: Claude must use at least one tool.
- `{"type": "tool", "name": "..."}`: Claude must use the named tool.
- `{"type": "none"}`: Claude cannot use tools.

With no `tool_choice` set, the app was running on `auto`, so Claude was choosing. Forcing a lookup depends on the model: Claude Fable 5.2, Mythos 5.2, Fable 5.1, Mythos 5.1, Opus 5.6, Opus 5.5, Sonnet 5.6 and Sonnet 5.5 return a 400 for `any` and `tool`.